# Seats and seat tiers in the Claude for Government readiness checks

Four checks on the Readiness page of the Claude for Government organization admin portal concern seats and seat tiers. A seat tier allows certain models and has usage limits, and a member needs one to use Claude. The names are similar, but each check describes a different gap.

The first gap is at the level of the organization. When **Assign a seat tier to the organization** is unfinished, the organization has no seat tier available at all, and no member can be given a seat until it has one. The organization owner clears it, or whoever the step names.

A tier can exist and still be unusable. **Assign a model to your seat tier** stays unfinished when no tier both allows a usable model and has usage limits high enough for one request. Nobody can then send a message, even with credits and seats in place. On the Seat tiers page the owner adds a model or raises the limits; Anthropic handles a tier that the owner can't edit.

**Allocate seats** concerns newcomers. While it is unfinished, new members arrive without a seat and cannot send messages. This one falls to the tenant administrator or to the organization that manages the billing account.

Individual people are covered by **Assign seat tiers to members**. It flags an active member who has no seat tier and therefore cannot use Claude. The owner fixes it on the Users page when a seat is free, and a member without a seat appears there as **Unassigned**.